**MCP notifications and real-time collaboration**

MCP notifications, the server-to-client change messages of the Model Context Protocol, enable real-time collaboration. In practice this means responsive AI applications that can adapt to changing contexts. The messages are event-driven: the MCP server decides when to send one based on its internal state changes, and no response is expected. In protocol version 2026-07-28 an application receives change notifications only after its MCP client opts in with `subscriptions/listen`, and delivery is best effort.